**Shared projects and Claude Desktop for Claude for Government**

Shared projects do not exist in Claude Desktop when it is connected to Claude for Government. A team that relied on one in Claude for Government Web replaces it in two parts. The project's instructions become a skill, which teaches Claude one task and can be reused. The project's reference files go into a shared folder. Follow the agency's policies for sharing data while doing both.